Short, direct sentences, liberal use of bullet points, and numbers and metrics wherever possible make up the writing style asked of Claude when it prepares a briefing for executives. Decisions that need to be made should be highlighted, and next steps should be clear and have owners attached. These five practices form the "Do" half of the style guidelines in the executive-briefing skill of anthropics/claude-agent-sdk-demos.